Hand-writing JSON for Claude API requests, as `curl` requires, can be avoided from the shell in two ways: pass typed flags, or pipe YAML to stdin. When part of the request lives in a file, its contents can be pulled into a stdin body or a structured flag value by writing `@path`, where `path` is the file's location. All of these conveniences belong to the Anthropic CLI, `ant`.